**Finding where a dream's result is stored**

The result of a dream, the asynchronous job in the Claude API's beta Dreams API that reorganizes a memory store from past sessions, is itself held in a memory store. To locate it, a caller looks in the dream's `outputs`, where an entry points to that store. The object types for these entries are named `BetaDreamMemoryStoreOutput` and `BetaDreamOutput`.